**Specific details within a procedural skill**

Favoring procedures over declarations, the Agent Skills guideline of teaching a method rather than a one-off answer, doesn't ban specific details. Output format templates are valuable, and so are constraints like "never output PII" and tool-specific instructions. The requirement applies to the approach, which should generalize across a class of problems even when the individual details inside the skill are specific.